**Why does the allowed-hosts list look incomplete?**

*Q: We configured well over a hundred host patterns on a Claude Code agent proxy credential, but the creation event I pulled from the Compliance API shows fewer. Did some fail to save?*

Check `host_constraint_truncated` first. In the `ccr_agent_proxy_credential_created` activity from `GET /v1/compliance/activities`, the optional `host_constraint` array lists the host name patterns the credential may be sent to, such as "api.example.com" or "*.example.com". The event includes at most 100 entries.

When the configured set is larger, the list is capped and the boolean `host_constraint_truncated` is true, meaning the event omits some configured patterns. The shortfall then comes from the cap on the audit event, so don't read that array as the complete set.